**Can Claude Desktop tidy up old Code tab sessions on its own? I have one long-running session I never want swept away.**

Yes. In **Settings > Code** or **Settings > Claude Code**, turn on either or both:

- **Auto-archive sessions after PR merge or close** archives a session when its pull request merges or closes.
- **Archive inactive sessions** archives a session, SSH sessions included, after the number of inactive days you choose.

To exempt your long-running session, open its menu in the sidebar and select **Pin**. Cloud sessions don't archive themselves, and Desktop usually waits while Claude is still working in a session. Archiving can lose work in a session's worktree, its isolated Git copy, so save what you need beforehand.